**What is `user.bucket` in Office agent traces? I see it next to the email on our Claude Enterprise spans.**

It's a deterministic hash bucket, calculated as the SHA-256 of the user's email, mod 30. It is one of the identity attributes on the root `agent.query` span that are populated only when the user signs in with a Claude account. The others are `user.email`, `user.account_uuid` (the Claude account UUID), `organization.id` (the Claude organization UUID), `org.rate_limit_tier` (the Claude subscription tier) and `org.type` (the Claude organization type). If your custom OpenTelemetry collector also receives spans from Amazon Bedrock, Google Vertex AI or gateway deployments, none of these six attributes will be on them.